# Deciding how Claude gets a screenshot after a batch action

With the computer use toolset `computer_toolset_20260801` on the Claude API, one response can hold several `tool_use` blocks, such as a click followed by typing. This is a batch action, and your application runs its blocks in order. Claude then needs to see the screen, and there are three ways to arrange that.

**Rely on the usual behavior.** On models that support the toolset, such as Claude Opus 5.6 (`claude-opus-5-6`), Claude typically makes `screenshot` the final call of a batch so that it can observe the outcome before determining its next move. This needs no extra work, but some batches may end on another action.

**Attach the screenshot yourself.** Choose this when Claude should always receive the current state of the screen. If a batch doesn't end with `screenshot`, capture one and add it as an extra `image` block on the last `tool_result` of the batch. Doing so saves a round trip compared with waiting for Claude to ask. For a batch that ended with `type`, the last result looks like this:

```json
{
  "type": "tool_result",
  "tool_use_id": "toolu_01Ppr3sZ3TnE9m6VUu4RyH2K",
  "toolset_name": "computer",
  "content": [
    { "type": "text", "text": "OK" },
    {
      "type": "image",
      "source": {
        "type": "base64",
        "media_type": "image/png",
        "data": "iVBORw0KGgo..."
      }
    }
  ]
}
```

**Ask for it in the prompt.** When you prefer to leave the result-building code alone, tell Claude in the system prompt to finish every batch with a screenshot. The `screenshot` call then arrives as an ordinary `tool_use` block, which your application answers with an image as it would any other screenshot request.